An application built on the Python SDK for the Model Context Protocol (MCP), protocol version `2026-07-28`, can read what a server supports as soon as the connection is open. Discovery takes place during the connect step, and the client object holds the outcome afterwards. Whether the server offers tools, for instance, is visible in `client.server_capabilities.tools`. In the following pseudo-code, `app` represents the host application.

```python
# Pseudo Code
async with Client(stdio_client(server_config)) as client:
    if client.server_capabilities.tools:
        app.register_mcp_server(client, supports_tools=True)
```